`capability_access_all_ga` is an action value on an RBAC Role Permission for an `organization` resource in the Claude API. It grants the subset of `capability_access_all`'s product-feature entitlements that are for stable features, as that subset stands at permission-check time. The broader mode, `capability_access_all`, covers every product-feature entitlement except `inference_hooks_inspection`. Neither mode grants model-access entitlements. Both values are returned by the beta List RBAC Role Permissions endpoint, which is available to Claude Enterprise organizations only.